The Brightcove plugin is an entry in the Claude marketplace that lets people manage Brightcove videos, players, live streams, analytics and more from Claude. Its listing describes Brightcove as "a leading video platform for hosting, managing, and delivering video." The plugin works through the Brightcove MCP server, which links Claude to the user's own Brightcove account.